A read-only copy is what a Claude Managed Agents (beta) agent sees when a file is mounted in its sandbox. The developer uploads the original, attaches it to a session as a file resource, and the session gets its own instance with a new `file_id`. The agent can read that instance, but it cannot modify the original uploaded file. Any changed version has to be written to a different path within the sandbox.